**Q: When did You.com first put a language model into search, and what did it do at first?**

That happened in 2021. Anthropic's customer story on You.com says the company became the first to integrate large language models (LLMs) into a search context that year, and the starting point was code generation for developer queries. The claim of being first comes from that story. A separate milestone followed in December 2022, when, by the same account, You.com became the first to connect an LLM to live web access. The company later evolved into a "productivity engine" that uses Claude among other models.